**The `cma-sandbox-source` image**

`cma-sandbox-source` is published with each release of the self-hosted Claude Managed Agents sandboxes, under the same tag as the `cma-sandbox` image. It carries the source of that image's GPL and LGPL packages, in the form of Alpine's build recipes and patches and the upstream archives they name. The image holds files only, so they have to be copied out to be read:

```sh
docker create --name cma-sandbox-source us-docker.pkg.dev/anthropic-public-registry/sandboxes/cma-sandbox-source:<version> -
docker cp cma-sandbox-source:/src . && docker rm cma-sandbox-source
```